Sam codes with assistive software that reads the terminal aloud. A teammate tried to help by enabling the matching Claude Code option in the repository's shared settings, but it had no effect.

The option is screen reader mode, and its variable, `CLAUDE_AX_SCREEN_READER`, can't be set from the `env` block of project settings (`.claude/settings.json`) or local settings (`.claude/settings.local.json`). The same applies to other variables starting with `CLAUDE_AX_`, such as `CLAUDE_AX_STARTUP_QUIET_MS`. Sam sets it in the shell or in user settings, `~/.claude/settings.json`; managed settings also work.

Three more variables follow this rule. `CLAUDE_CODE_USER_DIALOG_TIMEOUT_MS` sets the timer on an unanswered dialog. `CLAUDE_CODE_DISABLE_ATTACHMENTS` turns off attachment processing. `CLAUDE_CODE_DISABLE_FILE_MENTIONS` stops Claude Code from expanding `@` mentions of files and directories. Claude Code drops each from those two files and logs a warning that `claude --debug` shows.